**Claude web search for sales teams**

Claude with web search, announced by Anthropic on March 20, 2025, was presented as useful to sales teams. Anthropic said these teams can analyze industry trends with it to learn prospects' key initiatives and pain points. According to the company, that knowledge supports informed conversations with prospects, which can transform account planning and drive higher win rates.